Certificate requirements apply to a server certificate that you supply for an MCP tunnel in Claude Enterprise. If your certificate misses one of them, Anthropic rejects it, and the tunnel's proxy writes `tls handshake failed` for each request. The fix has two parts: check the server certificate, and renew it with a certificate that passes. A single handshake line during a reconnect is expected and doesn't indicate this problem.